**Monthly spend limit on the Linked billing approval page**

"Monthly spend limit" is the approval page's wording for a customer's spend cap on a Linked billing app (Claude Platform OAuth, beta). It bounds the amount that the app can bill that customer each month. The rules on caps bind the person who links the organization, and they equally bind the customer's Admin and Billing members working in the Claude Console.